The Claude Files API, which stores files for reuse by `file_id` in Claude API requests, has two storage limits. The maximum file size is 500 MB for each file. Total storage is 1 TB for each organization. The first number caps any single file, while the second caps everything that the organization keeps stored.